The Claude Code VS Code extension and the Claude Code JetBrains plugin bring Anthropic's coding agent into the editor. Both offer the same features as Claude Code elsewhere, embedded in the editor a developer already works in. When a teammate asks "Does it work in VS Code?", the answer is yes, and JetBrains users are covered as well. Each has its own docs page: code.claude.com/docs/en/vs-code and code.claude.com/docs/en/jetbrains.